**The first build of the self-hosted Claude Managed Agents Compose stack**

The first build of the Docker Compose stack for self-hosted Claude Managed Agents downloads from three places: Docker Hub, the Alpine package repositories, and GitHub releases. The host must therefore have network access on first start. The build happens as part of the command that starts the stack:

```bash
docker compose up --build -d
```